**Our dashboards show per-request spend drifting after the move from `claude-opus-5-5` to `claude-fable-5-2`, beyond what the price change explains. Is there a hidden setting?**

Check whether your requests set `effort`, the parameter that controls how deeply the model thinks. When it's omitted, Claude Opus 5.5 runs at `medium` and Claude Fable 5.2 runs at `high`, one level higher. The Claude API accepts the request either way and raises no error, so the only evidence is different cost, latency and results. Set `effort` explicitly in the requests you migrate so that a default isn't choosing the level for you. Then repeat your effort sweep, comparing levels on your own evals, with Claude Fable 5.2 as the model.